**Which Claude Desktop version do we need for HIPAA, and can we freeze it there?**

*Asked by an admin who likes pinned versions:* My plan is to deploy the minimum once and leave it alone.

The HIPAA configuration, an organization setting on Claude Enterprise plans, requires Claude Desktop v2.19675.0 or later. Freezing at that version won't hold up, though. For organizations with the HIPAA configuration, Anthropic's servers reject requests that come from versions older than the minimum, and Anthropic raises that minimum over time. A build that works now can later fall below the line, at which point members see an **Update required** dialog. Plan to keep updating Claude Desktop, either through automatic updates or by deploying each new version with your device management tool.